`error.details.error_code` is the field in a Claude API error response body that holds the endpoint-specific error code for Create Workspace (`POST /v1/organizations/workspaces`). Values that can appear there include `key_profile_mismatch`, `workspace_policy_violation` and `workspace_created_incomplete`, each tied to an HTTP status. These codes are not the only possible failures: like any method of the API, Create Workspace can also return the general HTTP errors.